# How to find machines running out-of-date Claude Code managed settings

An operator who distributes managed settings to Claude Code users can check at the LLM gateway which version each session picked up. Claude Code v2.1.327 and later can send a request header named `x-claude-code-managed-settings-checksum`. Its value is a `sha256:` hash of the managed settings that the session loaded, and its purpose is to reveal machines whose settings are stale.

**1. Turn the header on.** For the header to arrive at a custom `ANTHROPIC_BASE_URL`, or at the proxy in front of a Claude apps gateway (Anthropic's self-hosted gateway), set `CLAUDE_CODE_GATEWAY_HINT_HEADERS=1` in an admin source of managed settings.

**2. Fix the destination.** With a custom base URL, you control which host receives the hash by putting both variables in the same managed settings file or MDM profile. In `managed-settings.json`:

```json
{
  "env": {
    "ANTHROPIC_BASE_URL": "https://llm-gateway.example.com",
    "CLAUDE_CODE_GATEWAY_HINT_HEADERS": "1"
  }
}
```

**3. Let new headers through the door.** Claude Code's request headers and body fields are open lists. New capabilities appear over releases as additional `anthropic-beta` values, additional request body fields, and occasionally new `anthropic-*` or `x-claude-code-*` headers. The checksum header, which has a minimum version of its own, is an example of the last kind.

**4. Handle the value carefully.** Treat the hash as sensitive, the same way you treat the `managed_settings.resolved_sha256` attribute. Use it to locate out-of-date machines, and do not use it as a security control.